The stop sequence on a Claude API request, text that ends generation when it is produced, has a narrower effect with structured outputs. It ends the JSON early only at a place where the schema allows that text, and the inside of a string is one such place. At any other position, the text counts as output that doesn't match the schema.